A professional responsibility instructor, invited to speak to clinic students, asks what ethical standard their AI drafting tool is built around. The Claude for Law School Clinics plugin operates within the framework of ABA Formal Opinion 512 (2024). As the plugin's README summarizes it, lawyers may use generative AI but must meet five duties: ensure competence in the technology, maintain confidentiality, supervise outputs, communicate with clients about AI use where appropriate, and verify before relying. The README states that the plugin's safeguards are built for this model. Those safeguards include the labels on outputs, the confidence indicators, the verification prompts, and the explicit rule that research outputs are not authoritative. The instructor can pair the duty to verify with those prompts when explaining the tool.